Priya handles software procurement for an insurance analytics firm that recently signed up for a self-serve Claude Enterprise plan. A data engineer has asked to use Claude from his terminal, and Priya has started drafting a purchase request for an add-on.

She can discard the request. On new and self-serve Enterprise plans there is a single Enterprise seat, and Claude Code, the command line tool for working with Claude models in the terminal, comes with it. No additional purchase is needed. The engineer can go straight to installing Claude Code and authenticating with his Enterprise account.

This holds for new and self-serve Enterprise plans. Older Enterprise plans have several seat types, and on those plans Claude Code is available only on Chat + Claude Code seats or Premium seats.